**Q: For the Zoom plugin's Contact Center context-switching use case, I assume OAuth is always one of the required skills. Right?**

Not always. The Zoom plugin, a Claude plugin in the partner-built folder of Anthropic's knowledge-work-plugins repository, lists three skills for its "Contact Center App Lifecycle and Context Switching" use case, and only two are unconditional: `contact-center` and `zoom-apps-sdk`. The third, `zoom-oauth`, carries a condition: it is needed if backend identity mapping is required. An app with no such requirement needs only the first two skills for this use case, while an app that does map identities on its backend adds `zoom-oauth` to the set.